**Checking a tech stack: a GraphQL example**

Introspection data leaking in production, authorization bypassed at the field level, and query depth attacks that allow unbounded recursion are three checks tied to one technology. They illustrate how a team can add checks for its own tech stack through custom security scan instructions. The documentation of the Claude Code Security Reviewer GitHub Action groups them under the header "GraphQL Security".

```
**GraphQL Security:**
- Query depth attacks allowing unbounded recursion
- Field-level authorization bypass
- Introspection data leakage in production
```